Which key service should a cloud team prepare? If the organization runs Claude Models on Google Cloud (Anthropic managed), the answer is Google Cloud KMS. If it runs Claude Platform on AWS, the answer is AWS KMS. In both cases the service holds the customer-managed encryption keys (CMEK) used with Enterprise Frontier Safeguards (EFS), which is in beta. Before attaching one, note that the step cannot be reversed and that some features stop being available.